A plumbing dispatch company's support chatbot, built on Claude, likes to recap. After a customer types a phone number and street address while describing a leak, the bot repeats both in every later reply, even when the customer has only asked how long a water heater flush takes.

Anthropic's customer support agent guide has a guardrail for this. Personally identifiable information (PII), such as that number and address, should be stripped out of the chatbot's responses. The exception has two parts that must both hold: the PII is explicitly required, and including it is authorized. An answer about how long a flush takes needs neither detail, so the developer removes them from the reply before the customer sees it.